Host, path, and port are the three properties used to match outbound traffic from an @Claude session against the policy that allows or denies it. That policy takes the form of an ordered list of entries, each one either an allow or a deny. In the `config-guide` skill of `claude-tag-troubleshoot` (GitHub repository `anthropics/claude-tag-plugins`), these entries are the network rules of an identity profile, the reusable policy bundle for @Claude.